**Q: Once an AI agent has been compromised, what decides how bad it gets?**

A: Speed, according to Anthropic's "Zero Trust for AI agents" guide, which puts it this way: "When compromise occurs, speed determines damage." That is the guide's case for recovery capabilities, the means of rapidly restoring agents to a known-good state. Fast restoration minimizes the window in which a compromised agent keeps operating, and it limits the blast radius, meaning how far the damage spreads. The guide lays these capabilities out across its three tiers: documented rollback procedures at Foundation, automated rollback with health checks at Enterprise, and self-healing systems with automatic remediation at Advanced.